A reviewer at a bird-identification app pauses on an access request. A weekly job that only reads token counts and costs from Claude Models on Google Cloud (Anthropic managed) is asking for a role with "admin" in its name, and she wonders whether another ready-made role would do.

No other predefined role grants these permissions. On this platform, `roles/claude.admin` is the only predefined role that covers the usage and cost analytics endpoints (beta) and the legacy usage report, `GET /v1/organizations/usage_report/messages`. For the analytics pair, the permissions are `usageAnalytics.list` for `/v1/organizations/analytics/usage` and `costAnalytics.list` for `/v1/organizations/analytics/cost`.

The job calls these endpoints through the organization-level base URL with Google Cloud credentials, because Admin API keys don't work there. For dollar figures it must use the analytics cost endpoint, as this platform has no legacy cost report.